How much plumbing does it take to let an AI agent farm out talk proposals for a developer conference? The organizer's engineer budgets a week: code to decide when to spawn helpers, a connection per helper, and logic to merge their outputs into one feed for the UI.

With a multiagent session in Claude Managed Agents (beta), none of that orchestration code is written. The coordinator, meaning the agent that delegates, is given delegation tools automatically and decides for itself when to use them. The client behaves as it did with a single agent: it creates one session and reads one stream.

```python
session = client.beta.sessions.create(
    agent=agent.id, environment_id=env.id, async_tools={"type": "enabled"},
    budget={"type": "limit", "max_list_cost": {"amount": "2500", "currency": "USD"}},
)
```

In this Python call, `agent` is a coordinator created with a `multiagent` block, and the budget amount is in cents, so `"2500"` caps the session at $25.00.